**I set `hoursBack` to 2 on the urgent-support action in the email-agent demo, yet it labeled a message from this morning. Why?**

The search window is measured in whole days. The "Label Urgent Customer Support Emails" action in anthropics/claude-agent-sdk-demos (TypeScript) divides `hoursBack` by 24 and rounds up when it builds its Gmail-style query:

```typescript
const query = `to:support@company.com newer_than:${Math.ceil(hoursBack / 24)}d`;
const emails = await context.emailAPI.searchWithGmailQuery(query);
```

With `hoursBack` at 2, `Math.ceil(2 / 24)` is 1, so the query ends in `newer_than:1d`. A value below 24 therefore still covers a full day of mail sent to `support@company.com`. Larger values round up too, so 30 hours becomes `newer_than:2d`. The handler applies no finer time filter afterward. For a tighter window, you would have to filter the results on `received_at` yourself.